**Q: I re-explain my setup to Claude Cowork every time I start a task. Is there a way to set it up once and be done?**

Yes. Claude Cowork runs full tasks across your files and tools, and if you customize it once, every later task starts with your systems connected and your team's process already in place. Customization comes in three levels. Level 1 covers context and tools: connectors, which link Claude to systems like Slack or Jira, and Instructions, which are standing rules for how Claude works. Level 2 captures your process in Skills, instruction files for completing a specific task in a repeatable way. Level 3 is bundling and sharing through plugins, which package skills and connectors so teammates have what they need to get started.